Closing a tunnel client connection ends the calls on it, so in a Claude Enterprise MCP tunnel deployment those connections should not be cut off by duration or size caps. Raise this with your network team, along with permission for the stack to reach Anthropic, whenever you use a forward proxy. That forward proxy handles the Anthropic-bound connections and none of the stack's others.